An associate at a bank lists six competitors, names two slide titles and asks for a chart on one slide. He leaves everything else open and wants to know which of his instructions will be followed to the letter.

Anthropic's competitive-analysis skill, in the anthropics/financial-services repository, sorts these decisions into strict and flexible ones. It tells Claude always to use exact titles and section names when the user specifies them, a chart when the user says chart and a table when they say table, every competitor or data point listed, and exact values when given. Titles must fit without overflow, and elements must not overlap.

The rest is decided case by case. Where the user said nothing, Claude has room on creative titles, visualization type, number of competitors and rounding. The number of competitor categories and the dimensions to compare are also judgment calls. His six rivals therefore all appear.